The cutover plan for a newspaper's internal research assistant reads: save settings at noon, route staff traffic at 12:01. That minute isn't enough.

On Claude Platform on AWS, a bucket selected for Enterprise Frontier Safeguards (EFS, in beta) has to take effect first. Until it does, Sealed Safety Data (prompts, responses, and model reasoning, encrypted in Anthropic's format) might land in Anthropic-managed storage. A brand-new workspace doesn't avoid this, and neither does a Legacy Zero Data Retention (ZDR) arrangement.

The revised plan starts from an event, not the clock. Send only test requests that contain no sensitive data, watch the bucket for the first new object under `slab/` or `safeguards-data/slab/`, and wait 10 minutes after it arrives before routing real traffic. If another workspace already writes to the same bucket, new objects prove nothing, so ask the Anthropic account team before sending real traffic.